**Where do a subagent's blocked tool calls show up in a multiagent Managed Agents session?**

*If a subagent calls my custom tool or needs approval, will I see that from the main thread?*

You will. In a multiagent session of Claude Managed Agents (beta), the server cross-posts a subagent's blocking events to the primary thread, so they appear there too.

A blocking event is a tool call that needs an answer from you. It can be a custom tool call or a call awaiting confirmation under a permission policy, emitted as `agent.custom_tool_use`, `agent.tool_use` or `agent.mcp_tool_use`. A call whose `evaluated_permission` is `ask` needs a `user.tool_confirmation`, and an allowed custom tool call needs a `user.custom_tool_result`.